A nonprofit's fundraising coordinator, Elena, is drafting a request to Claude about her donation ad campaigns. Her first draft says only "summarize these results," yet her board cares about what to do next quarter, and they expect a spreadsheet and a written report.

The prompt should say both things outright. Claude can create Excel dashboards and Word documents, so Elena names those deliverables. She also states explicitly that she needs actionable recommendations for next quarter and that a historical summary alone won't do. A stronger request reads:

```
Analyze this campaign data and create an Excel dashboard and a Word report.
Tell me what's working, what's not, and where to reallocate resources.
I need to know what to do differently next quarter.
```

Asking for patterns and opportunities points Claude at decisions for the next quarter.